**Rebuilding a leaf from stored date values**

A verifier that saved Access Transparency events with parsed date values must regenerate the served text exactly before checking them against the beta transparency log (Claude Compliance API), because leaf strings, `reason_code` among them, are taken byte for byte. The format is RFC 3339 in UTC, ending in `Z`. Half a second past 18:40:00 renders differently in the two timestamps. One uses either no fraction or six digits, giving `18:40:00.500000Z`, and that is `created_at`. The other uses the shortest exact choice of zero, three, six, or nine digits, giving `18:40:00.500Z`, and that is `accessed_at`.